A plugin marketplace unpacks vendors' archives for an agent to summarize. On one run, opening a single file brought in instructions that nobody on the team wrote.

In a cloud environment on Claude Managed Agents (beta), reading a file with `read` can also load `CLAUDE.md` and `AGENTS.md` files as instructions. They come from that file's directory and its parent directories, up to the sandbox's working directory. Files they reference with `@` and a path, such as `@docs/setup.md`, load as well, up to five references deep. A reference can point anywhere in the sandbox, for example `@/etc/hosts`.

The only way to turn this off is to disable `read`. Since the summarizer needs that tool, the team should treat every repository, package or archive that outsiders can write as untrusted input, and check which powerful tools and credentials the agent holds while reading it.